# Four questions about `read_only` on Claude Tag domain entries

Domain entries are the allow and block rules in a Claude Tag Bundle. Every entry that the Claude Tag API returns includes a Boolean named `read_only` (`readOnly` in Java and PHP, `ReadOnly` in C# and Go). The API is in beta and is offered only to Claude Enterprise organizations.

**What can my code do with an entry where `read_only` is `true`?**
It can read the entry. An attempt to update it or delete it fails with status `400` and the error code `domain_read_only`.

**What makes an entry read-only?**
The entry uses a setting that this API cannot set. One example is a condition, an extra test on the request written in Common Expression Language (CEL) and shown in `match.condition`. Another is a priority of the entry's own, which moves it within the order of precedence that decides which entry applies to a request. A third is an approval requirement. These are examples, so other such settings can have the same effect.

**How do I find the entries that require approval?**
The response offers no way to do it. Such an entry shows up as a block entry, and it refuses requests the way a block entry does. Among read-only block entries, no field marks which ones are there because of an approval requirement.

**claude.ai shows "Read-only" beside an entry. Will my update be rejected?**
The label doesn't answer that. In claude.ai, **Read-only** describes which methods the entry allows, and it has no connection to the `read_only` field. Claude Tag read-only mode is unrelated to the field too. To learn whether the read-only rule blocks a write to an entry, look at `read_only` in the API response.